`deploy-guardian` is a deployment safety specialist included in the Rootly plugin for Claude. The plugin's marketplace listing names three kinds of work for it: blast-radius analysis, downstream dependency checks and cross-team coordination planning. Deploy safety is one of the four areas that the Rootly plugin covers, alongside incident response, on-call management and retrospectives.